**Q: Any way to attach a changelog when uploading a plugin by API?**

Yes, through `release_notes`, an optional form field of Create Plugin (`POST /v1/organizations/plugins`) in the Claude Plugins API for Claude Enterprise organizations. It is a string of up to 5,000 characters. The notes are stored with the version you are uploading, which for Create Plugin is the Plugin's first version, and they are shown in the version history in claude.ai.

Because the request is `multipart/form-data`, you send the notes as a form field next to the files. With cURL:

```
-F 'files[]=@SKILL.md;filename=skills/review-pr/SKILL.md' \
-F 'release_notes=First release'
```

The upload must also include the manifest, `.claude-plugin/plugin.json`.